Each Friday a community garden's planning app has Claude's code execution tool write out a watering schedule. The coordinator wants that schedule as an ordinary file on the office computer, and the developer has only the file's ID.

The Files API handles this in two Python SDK calls. The first fetches the file by ID, and the second writes the result to a path:

```python
file_content = client.files.download("file_011CNha8iCJcU1wXNR6q4V8w")
file_content.write_to_file("output.txt")
```

This works because the code execution tool produced the schedule. Downloads are limited to files created by that tool or by skills, so a seed catalog that the developer uploaded could not be saved this way. `client.files` needs SDK 0.124.0 or later and no beta header, and the Files API is not offered on Amazon Bedrock or Google Vertex AI.